`serve_to_desktop: true` is a legacy option in a Claude apps gateway policy that offers the policy's `cli` settings (its Claude Code settings under the legacy key) to Claude Desktop's Code tab. It does nothing when Claude Desktop connects through `bootstrapUrl`. If you move policies from `cli` to the recommended `code` key, remove every `serve_to_desktop` line in the same edit that renames the blocks.